Seven calendar days for the first report and 15 days for follow-up: those are the deadlines stated for notifying FDA of a fatal or life-threatening serious adverse event that is unexpected and related. Other unexpected related serious events get 15 calendar days, and the IND/IDE annual report summarizes serious events. The sponsor files these as IND Safety Reports under 21 CFR 312.32 for drugs or IDE reports under 21 CFR 812.150 for devices. The figures are those given by Anthropic's clinical-trial-protocol skill, whose drafts do not constitute regulatory advice.